An operations lead at a software consultancy already knows two places where the company's pitch decks and tone notes are kept, and he would like a more thorough search limited to certain tools, without retyping those preferences each time.

The Brand Voice plugin's discover-brand skill tells Claude to read a settings file, `.claude/brand-voice.local.md`, if it exists. From it Claude extracts the company name, the enabled platforms (notion, confluence, google-drive, box, microsoft-365, figma, gong, granola, slack), the search depth preference (standard or deep), the max sources limit, and any locations listed under "Known Brand Materials". His two known places belong under that heading, and "deep" is the depth he wants. The file is optional: when none exists, discovery proceeds with all connected platforms and standard search depth.